**Sorting alerts by what went missing**

An on-call administrator at a film production company, Noor, gets a batch of alerts that Claude Desktop policy is overridden on some computers. She wants to handle sandbox gaps first without contacting each user to learn what kind of gap they have.

The `why` attribute of the Claude Desktop event `desktop_local_policy_check_failed` gives a one-word answer. It names the first kind of limit that is missing, with values such as:

* `sent_sandbox` for the sandbox settings
* `sent_rules` for permission rules
* `settings_unanswered` if Claude Code didn't say which settings it applies

Because `why` reports only the first kind, other limits may be missing as well; the warning in the device's `main.log` names the missing limits. The attribute requires Claude Desktop 19.28495.1 or later, and the collector receives the event only with `otlpEndpoint` set and `otlpDesktopLogLevel` not `off`.